**The connection section of Anthropic's warehouse skill for Claude Tag**

Anthropic's warehouse skill, a markdown file of instructions read by its Claude Tag data analytics agent in Slack, has a dedicated section on how the agent connects to the data warehouse. It covers each path (CLI, direct API, or an MCP server) and exactly how authentication works for that path. Clement Peng and Lily Zhao of Anthropic's Data Science and Data Engineering team described it in an August 13, 2026 article. They said that with the connection mechanics in the skill, the agent can explain its own constraints and fail cleanly.